**Getting a token to link a Bedrock project to an EFS user profile**

About an hour is the lifetime of the token that a platform needs for linking an end customer's Amazon Bedrock project to their Anthropic user profile under Enterprise Frontier Safeguards (EFS). It must be a new token requested for that project. AWS returns it as `applicationToken`, to be stored in the `APPLICATION_TOKEN` environment variable. With `PROJECT_ID` holding the project's ID, it comes from this AWS CLI command:

```bash
aws bedrock start-trusted-access-program-project-application --program-identifier anthropic-efs --project-identifier "$PROJECT_ID" --region us-east-1
```